**Setting up Claude Code's status line from your shell prompt**

If you would like Claude Code's status line to be based on your existing shell prompt, it can be configured automatically from that prompt. If you have something different in mind, you can describe it in words instead. Both routes go through one command, `/statusline`: submit it alone for the automatic setup, or add your description after it to configure the status line your way.